Before touching the newest message in a Ruby tool loop, the code confirms that it really holds tool results: the role is `:user` and the content is an Array. That check is part of the caching pattern for the Claude SDK's beta tool runner. Each pass fetches a message with `runner.next_message`, stops on nil, inspects `runner.params[:messages].last`, and stops again if the stop reason is not `:tool_use`. Every `:tool_result` block found along the way receives the value `{type: "ephemeral"}` under the prompt caching key `:cache_control`.

```ruby
loop do
  message = runner.next_message
  break unless message

  last = runner.params[:messages].last
  if last && last[:role] == :user && last[:content].is_a?(Array)
    last[:content].each do |block|
      block[:cache_control] = {type: "ephemeral"} if block[:type] == :tool_result
    end
  end

  break if message.stop_reason != :tool_use
end
```